# `attachVideo()` Versus `renderVideo()` in the Zoom Video SDK for Web

Two rendering methods exist on the media stream that `client.getMediaStream()` returns in the Zoom Video SDK for Web. The Video SDK Web reference in the Zoom plugin marks `renderVideo()` as deprecated and directs new code to `attachVideo()`.

| | `attachVideo()` | `renderVideo()` |
|---|---|---|
| Status | The method to use | Deprecated |
| Target | Returns an element that the app appends | A canvas or container passed as the first argument |
| Sample call | `stream.attachVideo(userId, VideoQuality.Video_360P)` | `stream.renderVideo(canvas, userId, 640, 360, 0, 0, 3)` |

**Working with `attachVideo()`.** In the reference's React pattern, a `useEffect` keyed on `[isVideoOn, stream, currentUserId]` waits until all three have values, calls `await stream.attachVideo(currentUserId, VideoQuality.Video_360P)` for the local user, and places the result with `containerRef.current?.appendChild(element)`. The reverse operation, `await stream.detachVideo(userId)`, hands back either an array or a lone element. Cleanup therefore uses `Array.isArray(elements)` to decide whether to call `.remove()` on each item or on the single element.

**Living with `renderVideo()`.** Apps that must render to a canvas face two rules. First, the canvas needs to be in the DOM already; one built with `document.createElement('canvas')` and left unattached shows nothing. Second, all streams should share one rendering control:

```javascript
await stream.renderVideo(videoContainer, userId, width, height, x, y, quality);
```

The reference labels a separate control for each participant as wrong. By its account, multiple controls use excessive resources and performance falls significantly with more participants, whereas a single control handles its internal layout efficiently.